Whichever route a company takes to link its storage for Enterprise Frontier Safeguards (EFS) on Claude Platform, part of the job sits in its own cloud account. What differs is the Anthropic side. Teams that work programmatically use the Admin API's customer-owned storage steps. Teams that prefer the Claude Console open Data retention (platform.claude.com/data-controls/retention), choose **Organization**, find **Storage destinations**, and start **Connect storage**.